While waiting at an airport gate, Amara, a nutrition coach, subscribed to a paid plan in Claude for iOS on her iPhone. A week later she wanted her money back and started drafting a message to Claude's Support team, expecting them to reverse the charge.

They can't do that. A plan paid for on Claude for iOS is purchased through the Apple App Store, which means Apple processed the payment. Only Apple can review the request and issue a refund, and Claude's Support team can neither access nor refund App Store charges. Amara needs to take her request to Apple at reportaproblem.apple.com, signed in with the Apple Account that made the purchase. The outcome is not guaranteed, because refunds for App Store purchases are granted at Apple's discretion. Asking for the refund also leaves the subscription running until she cancels it.